**Where can I actually get self-hosted sandboxes for Claude agents? We buy through a cloud provider on some projects and direct from Anthropic on others.**

Three platforms offer them, all through the Managed Agents API:

| Platform | Status | Models |
| --- | --- | --- |
| Claude API | Beta | All models |
| Claude Platform on AWS | Beta | All models |
| Claude Models on Google Cloud (Anthropic managed) | Beta | All models |

A self-hosted sandbox relies on an environment worker, the process on your infrastructure that claims sessions and runs their tool calls. Google Cloud carries one condition: you write that worker yourself, and it calls the Environments Work endpoints.

On the two cloud platforms, the worker authenticates with that platform's credentials, and environment keys generated in the Claude Console don't work there. The required beta header is `managed-agents-2026-04-01`.